**Worked example: finding the Apex Innovations sublease**

Three sublease agreements are indexed, and a reader wants to know which one involves a particular sublessor. The Claude Cookbook guide "Summarization with Claude" solves this in Python with its `LegalSummaryIndexedDocuments` class, which ranks document summaries first and then reads the best match in full.

```python
lsid = LegalSummaryIndexedDocuments(client=client)
lsid.add_document("doc1", document1)
lsid.add_document("doc2", document2)
lsid.add_document("doc3", document3)
lsid.generate_summaries()  # happens at ingestion

legal_query = "What contract is for the sublessor Apex Innovations, LLC?"
ranked_results = lsid.rank_documents(legal_query)
top_doc_id = ranked_results[0][0]
relevant_clauses = lsid.extract_relevant_clauses(top_doc_id, legal_query)
```

**Ranking.** `rank_documents` sends each summary and the query to `claude-haiku-5-5` in its own request, with `max_tokens=1024` and `output_config={"effort": "low"}`, asking for a relevance rating from 0 to 10 as a bare number. The printed result was:

```
Initial ranking: [('doc1', 8.0), ('doc3', 0.0), ('doc2', 0.0)]
```

The correct agreement, `doc1`, came first with 8.0, and the other two scored 0.0.

**Extraction.** `extract_relevant_clauses` passes the query and the full content of `doc1` to `claude-sonnet-5-5` with `max_tokens=8192`. The prompt asks for the most relevant clauses in their original legal language, separated by `---`, plus an answer to the query. The reply is split on those separators into a list, and empty pieces are dropped.

**Outcome.** The output quoted the clause naming the sublessor and a recital about the Master Lease. The answer from this `claude-sonnet-5-5` step also flagged a mistake in the question: the query said "Apex Innovations, LLC", but the agreement names the sublessor as "Apex Innovations, Inc."